**Can I delete the storage destination later if we change our minds?**

We're about to attach a customer's own bucket to a workspace for Enterprise Frontier Safeguards (EFS) on Claude Platform. I told them we could try it for a while, then remove the storage destination and let them clean up the bucket. Anything wrong with that?

**Answer:** Yes, and you should correct it with them before setup. Once a workspace has used the customer's bucket, your platform can't delete that bucket's storage destination. The customer should go in planning to keep three things: the bucket itself, their key if they hold one, and Anthropic's access to both the bucket and the key.